Cyclists talk back constantly in a bike-fitting chat: Claude thinks, calls a frame-size tool, answers, and the rider types another question. The developer is choosing a model and wants cached history to survive those typed replies.

With thinking and prompt caching in the Claude Messages API, the outcome depends on the model. Thinking blocks are preserved by default, even after user content that is not a tool result, on Claude Opus 4.5 and later Opus models, Claude Sonnet 4.6 and later Sonnet models, Claude Haiku 5.5, and every Claude Fable and Claude Mythos model. There, earlier thinking stays in context as part of the cached prefix, and the cache remains valid.

On other models, the rider's typed reply invalidates the cache and strips all previous thinking blocks from context. A model from the first group, such as Claude Sonnet 4.6, suits this chat.